Deleting the named set of access that Claude uses in a Slack channel or workspace, or changing which connectors it includes, can be done only in claude.ai. The API does cover creation and editing, which claude.ai also supports. This split applies to the Claude Tag Bundle, and it is described on the Anthropic Terraform provider's page for `anthropic_beta_claude_tag_bundle`.